**Q: So in the Zoom plugin's RTMS bot, any WebSocket error kicks off a reconnect, right?**

No, only a `close` event does. The RTMS (Real-Time Media Streams) bot example in the Zoom plugin, part of Anthropic's knowledge-work-plugins repository, attaches the same disconnection handler to `close` on both the signaling and media WebSockets. Losing either socket therefore starts a reconnect through the `connect()` method of `ResilientRTMSConnection`. The `error` listeners on the two sockets just write a log line.

```javascript
this.signalingWs.on('close', handleDisconnection('SIGNALING'));
this.mediaWs.on('close', handleDisconnection('MEDIA'));

this.signalingWs.on('error', (error) => {
    console.error('[SIGNALING] Error:', error.message);
});

this.mediaWs.on('error', (error) => {
    console.error('[MEDIA] Error:', error.message);
});
```

The string given to `handleDisconnection` labels which socket dropped in the log message.